The model-update skill in Anthropic's anthropics/financial-services repository gives Claude a rule about order of work: "Always reconcile your estimates to the company's reported figures before projecting forward". It pairs this with a disclosure instruction. Claude is to note any non-recurring items and to say whether its estimates are GAAP (prepared under generally accepted accounting principles) or adjusted.